A key owned by another organization produces different Claude API errors depending on the call that code in a `limited` cloud sandbox makes (Claude Managed Agents, beta). Vault and vault credential requests get a 403 starting `The organization that sent this request is not allowed from this sandbox.` Memory store, memory and memory version requests get a 403 starting `This credential's organization is not allowed from this sandbox or network.` File uploads and downloads get a 404 whose text leaves the cause unnamed. In each case the call belongs outside the sandbox.